Declaring remote Model Context Protocol (MCP) servers on a Managed Agents agent is not a listed option on every platform that offers Claude's MCP connector. On one of them, the connector is listed through the Messages API only. It is in beta there, works with all models, and requires `mcp-client-2025-11-20` or `mcp-client-2026-11-21` as the beta header on the request. That Messages-only platform is Microsoft Foundry.